**Q: I installed Claude Code in VS Code, but the chat panel opens completely empty. What should I try?**

An empty chat panel in the Claude Code VS Code extension calls for two steps. First, update the extension to v2.1.309 or later from VS Code's Extensions view. Second, open the Command Palette with `Cmd+Shift+P` on Mac or `Ctrl+Shift+P` on Windows and Linux, and run **Developer: Reload Window**.

After the reload, the panel may show a notice reading `Claude Code couldn’t load`. If it does, try the steps that the notice lists. If the panel still won't load after all of that, collect the log with **Claude Code: Show Logs**, remove anything private from it, and report the issue.